**Q: I trigger Claude Code runs over HTTP. Now that routines are called scheduled tasks, did the API identifiers get renamed as well?**

No, the API kept the earlier name. Claude Code cloud scheduled tasks can have an API trigger, which starts a run when you send an HTTP POST with a bearer token to the task's own endpoint. On that surface, the "routines" naming remains in the `/fire` endpoint path, its beta header, its response `type`, and the `<routine-fire-payload>` tag. The reference page is also still titled "Trigger a routine through the API", so search for that title instead of one containing "scheduled task". Cloud scheduled tasks in Claude Code are in research preview, so their behavior, limits, and API surface may change.